Realistic expectations for AI at work depend on knowing both the strengths and the weak points of generative AI, hallucinations and knowledge cutoffs among them. Small business owners and employees can learn to spot these capabilities and limits, and see why the limits matter when putting AI to work, in the Claude Academy course "AI Fluency for small businesses."